**Reference: the five options in Claude Code's rewind menu**

Rewind takes a Claude Code session back to a checkpoint. Checkpoints need no manual step, because every prompt the user sends creates one. The feature exists so that a wrong turn can be undone directly, without a string of prompts to argue Claude back on course. Double-tapping Escape on an empty prompt opens the menu.

The options fall into two groups. Three of them restore an earlier state, and two of them summarize part of the conversation.

| Option | Effect |
|---|---|
| Restore code and conversation | Rolls back the files and the chat together |
| Restore conversation | Rolls back the chat only |
| Restore code | Rolls back the files only |
| Summarize from here | Summarizes everything after the checkpoint |
| Summarize up to here | Summarizes everything before the checkpoint |

The two summarize options have similar names and opposite directions, so an example of each helps. Suppose a developer paused an implementation to ask Claude several unrelated questions. "Summarize from here," applied at the checkpoint where the detour began, condenses that side conversation and frees space. Suppose instead that the session opened with a lengthy setup phase before real implementation started. "Summarize up to here," applied at the checkpoint where setup ended, compresses the setup and leaves the implementation exchanges as they were.